**Q: Which tools come with Clutch.co in Claude? Exact names, please.**

The Clutch.co listing in the Claude marketplace names five tools for working with B2B service providers, which are agencies and consultants that serve other businesses:

- `get_service_provider_reviews`
- `recommend_service_providers`
- `send_message_to_provider`
- `get_provider_info`
- `instant_vendor_quotes`

Two of the names begin with `get_`, and the remaining three refer to recommendations, messages, and quotes. The listing gives only the names of these five tools, without parameters or individual descriptions. They appear under a listing whose stated aim is to help users find agencies, get quotes, and hire a trusted company for a project.